**Q: What does the last message look like after the k12-lesson-plan-creation skill delivers a lesson packet?**

Anthropic's skill instructs Claude to end every output turn with exactly one closing message, and that message does three things in a fixed order. First, where it applies, comes a bolded offer to print paper stand-ins for classroom equipment named in the lesson's Materials, such as coins or dice. Second is a question asking whether the teacher is satisfied with every artifact produced or wants changes. Third are 3–4 specific iteration options, meaning concrete next changes customized to the subject and topic. These rules make up Step 5c of the skill.